Ten minutes before a leadership meeting, a finance director named Tomás gets three questions from the chief executive. How many people work here now? Which teams might lose staff? Is pay uneven anywhere? Normally he would open the HR system, hunt through several screens and copy figures into his notes.

The Shapes listing in the Claude Marketplace describes a shorter route for companies that use Shapes. Through Shapes MCP, the connection between Claude and live HR data, a user can ask Claude about headcount, attrition risk (the chance that employees leave), compensation gaps, time off and more. The listing writes "comp gaps" for compensation gaps. It says users get instant answers without switching tools. For Tomás, that means typing each question into his Claude conversation instead of moving to another application to find the figure.